Restocking routes for a vending-machine operator come from an earlier Claude model. The developer wants it to work through shelf counts and driving order before it gives a plan, but the model rejects requests for adaptive thinking.

Extended thinking exists for exactly this gap: getting thinking from an earlier model where adaptive thinking isn't available. Each Messages API request includes a `budget_tokens` value, and Claude thinks against that budget before it starts its answer. In Python, the relevant arguments to `client.messages.create` are:

```python
max_tokens=16000,
thinking={"type": "enabled", "budget_tokens": 10000},
```

The budget must be at least 1,024 tokens and less than `max_tokens`. Extended thinking is deprecated, and Claude 4.7 and later models return a 400 error for it. On any model that accepts adaptive thinking, the operator should use adaptive thinking instead.